Suppose a Claude Code self-hosted runner image ships the GitHub CLI and its sessions receive a github.com credential, a `GH_TOKEN` for example. That combination calls for one more host in the egress rules, and it does so both with and without `--use-anthropic-git-proxy`, the flag that sends `github.com` git traffic through `api.anthropic.com`. Open port 443 to `api.github.com`. Self-hosted environments are available to Team and Enterprise plans as a public beta.